**Q: A code reviewer flagged that our two Claude Managed Agents scripts send the `user.message` at different moments. One must be a bug. Which?**

Possibly neither. The Python SDK patterns for custom tools (tools your client runs) come in two forms, and they want opposite orders.

- **Simple streaming loop:** open the event stream first, and only then send the `user.message`.
- **Reference loop** (the `async` version that reconnects, restarts and retries): send the `user.message` first, and start the loop afterwards.

The simple loop is the one that begins like this, and the message goes out once this stream is open:

```python
with client.beta.sessions.events.stream(session.id) as stream:
```

The reference loop begins by reading the session's history and ends at once if the last turn is over, so it needs the message to be there already. Check which loop each script uses before changing the order.